Run threads in Claude Managed Agents (beta) are the session threads in which the agents of a workflow run work, a workflow run being one execution of a program that the agent wrote. All of them work in the session's sandbox and use the same files, including the files of a memory store that the session mounts. An inline agent, one the workflow defines, uses its MCP servers with the credentials that the session resolves for them. Conversation history is the part that isn't shared, since every thread has its own.